**Q: Claude Code shows my MCP server as connected, so I assumed setup was finished, but Claude has no tools from it. Why?**

A connected status doesn't guarantee tools. Run `/mcp` in a session and select the server to view its tool list. An empty list means the server started without registering any tools, and the usual reason is a missing required environment variable, such as an API key.

You can supply the variable with `--env KEY=value` on `claude mcp add`, or in the `env` field of the server's `.mcp.json` entry:

```json
{
  "mcpServers": {
    "my-server": {
      "type": "stdio",
      "command": "npx",
      "args": ["-y", "<package>"],
      "env": { "KEY": "value" }
    }
  }
}
```

The server's own documentation lists the variables it needs. Restart the session after editing `.mcp.json`.